**Troubleshooting an MCP tunnel migration from the research preview (Claude Enterprise)**

**Tunnel clients disconnected after a token change during an upgrade.** On release 3.0.0 or later, rotating a Beta token disconnects the tunnel clients that use it. Don't rotate it for an upgrade.

**The old install worked from this network without an allowlist entry. Does the new one need one?** Yes, if it uses a connect token. The organization's IP allowlist applies to connect tokens, whereas it places no limit on where a research preview tunnel's token works. Add an entry for the install.

**The wait times out while stopping an old Helm install.** For a tunnel marked "This is a beta tunnel", the stop sequence is:

```bash
kubectl -n mcp-tunnel scale deployment/mcp-tunnel --replicas=0
kubectl -n mcp-tunnel wait --for=delete pod --timeout=330s \
  -l app.kubernetes.io/instance=mcp-tunnel,app.kubernetes.io/component=gateway &&
  helm uninstall mcp-tunnel -n mcp-tunnel
```

Run `kubectl -n mcp-tunnel get pods` and check for a stuck pod before you try the sequence again.

**The values or image names on an alpha install don't match the current release.** A `3.0.0-alpha` chart uses different ones. Contact the Anthropic account team for the steps, and do so before you create a token or upgrade. ID, domain, and connectors are retained, but calls that run long may be cut during the upgrade.

**The tunnel's page has no Beta badge and no Beta token.** The organization lacks access to MCP tunnels, because preview access isn't carried forward. The account team handles the request.